**Q: A coworker told me that raw video in the Zoom Meeting SDK for Windows goes up to 1080p. Is that right, and which smaller sizes can I pick?**

Your coworker is right. The Windows Meeting SDK reference in the partner-built Zoom plugin, in Anthropic's knowledge-work-plugins repository, lists five available resolutions, and 1920x1080 is the largest of them. The smallest is 160x90, with 320x180, 640x360 and 1280x720 in between. You choose one by passing a `ZoomSDKResolution` value to `setRawDataResolution(...)`:

```cpp
videoHelper->setRawDataResolution(ZoomSDKResolution_90P);    // 160x90
videoHelper->setRawDataResolution(ZoomSDKResolution_180P);   // 320x180
videoHelper->setRawDataResolution(ZoomSDKResolution_360P);   // 640x360
videoHelper->setRawDataResolution(ZoomSDKResolution_720P);   // 1280x720
videoHelper->setRawDataResolution(ZoomSDKResolution_1080P);  // 1920x1080
```

The number in each constant's name matches the frame height in pixels.